**A camera-rental helper that was created but never driven**

A film-equipment rental desk wants its Claude Managed Agents session to check stock through a Go function. The developer built the SDK object that executes such custom tool calls and then could not see how to run it or clean it up.

That object is the session tool runner. `client.Beta.Sessions.Events.NewToolRunner` accepts three arguments: a context, the session ID and an `anthropic.SessionToolRunnerOptions` value. Release the result with `defer runner.Close()`, and drive it by ranging over `runner.All()`.

```go
runner := client.Beta.Sessions.Events.NewToolRunner(runCtx, session.ID, anthropic.SessionToolRunnerOptions{
    Tools: []anthropic.BetaTool{checkStock},
})
defer runner.Close()
for _, err := range runner.All() {
    if err != nil && !errors.Is(err, anthropic.ErrSessionTerminated) {
        panic(err)
    }
}
```

`runCtx` is shared with the application's event loop, which still handles confirmations and messages. The latest SDK is needed, since older runners can run denied calls.